The Goony plugin for Claude, a weekly planner listed in the Claude marketplace, provides 14 tools. Its listing names them in alphabetical order:

- `add_fixed_events`
- `add_tasks`
- `complete`
- `explain_block`
- `find_items`
- `get_changes`
- `get_context`
- `get_plan`
- `list_tasks`
- `manage_categories`
- `move_block`
- `pin_block`
- `update_settings`
- `update_task`

These are all the tool names that appear on Goony's marketplace page.